**What `/diff` loses without the telemetry plugin**

Dropped rows are the only consequence when Claude Code's `/diff` pane runs without `$.telemetry`; nothing else about it changes. That noun is the telemetry plugin's, which lets a built-in or official plugin record an event as a first-party analytics row. Its two events are `log` and `mark`, and the `diff` mod, the plugin behind `/diff`, calls both, as `$.telemetry.log` and `$.telemetry.mark`.